Whether a lesson already exists decides which skill from Anthropic's anthropics/k12-teacher-skills repository applies. A brand-new lesson, even one requested with leveled or differentiated materials, goes to `k12-lesson-plan-creation` as a single package. A lesson that the teacher supplies or identifies by name, and wants adapted for different proficiency levels, goes to `k12-lesson-differentiation`. That second skill excludes quizzes, rubrics, grading and assessment feedback from its purpose.